Claude for Google Sheets is the spreadsheet part of Claude for Google Workspace, the beta add-on from Anthropic that also covers Google Docs and Google Slides. It has three stated uses: building financial models, analyzing the user's data, and pulling in live numbers from the user's data sources.